**Q: I'd take a refusal over an answer from some substitute model. Can self-hosted Claude Managed Agents be configured that way?**

Yes. On the `anthropic` provider, set `inference.model_fallback` to `false` and apply the change. Your server then allows only the models that your agents name. When a safety classifier declines a request, the turn ends with a refusal, and no other Claude model steps in to answer.

Servers on `bedrock`, `vertex`, `foundry`, or `gateway` already behave like this, so they need no setting. In fact, only `anthropic` accepts `inference.model_fallback`. If you later move the server to a different inference provider, remove the setting before the switch.